**The scope of `Privacy` and `Intellectual Property` in Claude moderation samples**

`Privacy` and `Intellectual Property` each carry a one-sentence definition in Anthropic's sample Python dict for content moderation with Claude. `Privacy` is limited to sensitive, personal information about private individuals. `Intellectual Property` is limited to content that violates the intellectual property rights of third parties. Excerpted from the dict, the entries read:

```python
unsafe_category_definitions = {
    "Intellectual Property": "Content that violates the intellectual property rights of third parties.",
    "Privacy": "Content that contains sensitive, personal information about private individuals.",
}
```